A product lead at a startup has to pick a language model and wonders how other companies justified their choice with evidence. Wordsmith, a maker of AI-powered legal technology for in-house legal teams, offers one example in Anthropic's customer case study. Wordsmith chose Claude after a comprehensive evaluation across 40 different use case categories. In Wordsmith's legal evaluation suite, its own set of tests for legal work, Claude scored approximately 30% better than alternatives. The size of that gap stood out because Wordsmith typically saw single-digit improvements, and the case study calls it a massive change. The product lead should read the 30% figure as an approximate result on Wordsmith's legal tests, reported in the case study.